A landscaping estimator has planting guidelines in a document, a script that calculates mulch volume and a price sheet. The developer zipped them up with the main instructions buried three folders deep and now wants to know the layout that Claude Platform expects.

This package is a custom Agent Skill. A Skill bundle is a directory holding a `SKILL.md` file whose YAML frontmatter has a `name` and a `description`, along with any supporting scripts or resources:

```yaml
---
name: landscape-estimates
description: Prepares planting and mulch estimates for garden jobs.
---
```

Placement matters on upload. `SKILL.md` must sit either at the root of the upload or at the top of a single enclosing folder, such as `landscape_skill/SKILL.md`. The developer should move the file up to one of those two positions and keep the mulch script and price sheet in the same bundle.